Evaluating an AI-differentiated lesson involves two separate things in the anthropics/k12-teacher-skills evals: the tiered differentiation itself and the model's clarification behavior. Each has its own rubric. Criteria for the tiers are in `differentiation.csv`, while clarification behavior is scored with `clarifying_question.csv`. Both CSV files are stored in the `k12-lesson-differentiation/rubrics/` folder, which is devoted to scoring differentiation outputs.